A person who wants the most recent training data among the Claude models with cutoffs given in the Claude Help Center is looking for June 2026. Five models reach that knowledge cutoff, the date where training data ends: Claude Haiku 5.5, Claude Sonnet 5.5, Claude Opus 5.5, Claude Fable 5.1 and Claude Fable 5.2. Questions about later events may not get accurate information from any of them.